For each finished research thread, Owen wants a log line showing which model and tool settings it ran with. His parser assumes that the model is a plain string, and he needs to check this before shipping.

The response to Archive Session Thread (Claude API, Managed Agents beta) includes `agent`, a snapshot of the agent at thread creation time. In Anthropic's example response, `model` is an object:

```json
"model": {
  "id": "claude-opus-5-5",
  "effort": { "type": "low" },
  "inference_geo": "inference_geo",
  "speed": "standard"
},
"tools": [
  {
    "configs": [],
    "default_config": {
      "enabled": true,
      "permission_policy": { "type": "always_ask" }
    },
    "type": "agent_toolset_20260401"
  }
]
```

Owen reads the model name from `agent.model.id`, next to `effort`, `speed` and `inference_geo`. A `tools` entry of type `agent_toolset_20260401` has `configs` and a `default_config` holding `enabled` and a `permission_policy`. An advisor thread's agent (`"type": "advisor"`) has a plain string `model` instead.